**Q: Does `API key has been deactivated.` always mean I need a brand-new key for the Compliance API?**

Only sometimes. The Compliance API returns this 401 `authentication_error` message in two different situations, and the text alone does not tell you which one applies:

- **The key was disabled.** Re-enable it, then resend the request.
- **The key was deleted.** There is no way to restore a deleted key, so create a new one and switch your integration to it.

Find out which happened before you generate a replacement, because re-enabling a key that was only disabled saves you from updating the secret in your client. Resending the same request without either fix will not help.